Workspace-scoped API keys work as they are for Managed Agents resources in Anthropic's beta Terraform provider (`anthropics/anthropic`), because those resources need a Claude API credential that acts in one workspace. A key with no workspace scope also qualifies, provided the provider block sets `workspace_id`. That option dates from provider 0.2.0 and excludes Admin API keys. Two keyless credentials meet the requirement too, and they are preferred over keys: a plain `ant auth login` and a Workload Identity Federation profile with the `workspace:developer` scope.